Rosa is preparing the first trial channel for Claude Tag, Claude working in Slack channels with its own accounts in the team's tools. She has one powerful credential to attach, and her teammates don't want an assistant joining every conversation.

When binding the pilot channel's access, she keeps elevated credentials on private-channel scopes. She also writes the channel's instructions on day one, covering tone, scope, what routes to a human, and what never to touch:

```text
Keep answers short and cite the dashboard you used.
Only take on reporting questions for this team.
Route anything about customer contracts to a human.
Never touch production configs.
```

Because Claude Tag should stay quiet unless tagged, Rosa sets `How Claude participates` to `Only when @-mentioned` for that channel.